Someone at a parking-garage payments company pasted the private key that signs its agents' tokens into a public chat channel.

For agent identity in self-hosted Claude Managed Agents, the leak response starts immediately:

- Publish a key set that holds only a new key.
- Clear the cache of the web host that serves the keys.
- Restart every server with the new key.
- Keep the leaked key out of `published_key_files`.
- Check that each server logs the new key's ID as `signing_key_id`.

Receivers, the MCP servers or gateways that verify tokens, accept the leaked key until they get the new set. The company therefore has each receiver's owner fetch or paste that set now. Each owner confirms that every instance dropped the leaked key, and then revokes each session or credential issued for the company's tokens.